**Anthropic's suggested review wording for Claude Sonnet 5**

The recommended code-review prompt for Claude Sonnet 5 makes coverage the goal and defers filtering to a separate verification step. It also requests two labels per finding, confidence and estimated severity, for a downstream filter to rank by.

```text
Report every issue you find, including ones you are uncertain about or consider low-severity. Do not filter for importance or confidence at this stage - a separate verification step will do that. Your goal here is coverage: it is better to surface a finding that later gets filtered out than to silently drop a real bug. For each finding, include your confidence level and an estimated severity so a downstream filter can rank them.
```